Anthropic's `k12-lesson-plan-creation` skill tells Claude to report two outcomes to the teacher directly in Step 5b, where the documents are made. If the lesson has no student page, Claude is to state that plainly; the skill's sample wording begins "This lesson is oral, so there's no student handout — students will work with …". If making the documents fails entirely, Claude is to say so and not silently fall back to chat.